**To have a Managed Agent look up today's prices, flipping on the web tools is all I need, correct?**

That's only half of it if your environment uses `limited` networking. First, a Claude Managed Agents job that reads live web data needs both tools enabled on its agent. In TypeScript:

```typescript
const agent = await client.beta.agents.create({
  name: "Pricing Researcher",
  model: "claude-opus-5-6",
  tools: [
    {
      type: "agent_toolset_20260401",
      default_config: { enabled: true, permission_policy: { type: "auto" } },
      configs: [
        { name: "web_fetch", enabled: true },
        { name: "web_search", enabled: true },
      ],
    },
  ],
});
```

Second, `limited` networking lets `web_search` and `web_fetch` reach only the hosts in `allowed_hosts`. With none listed, they return no page or search result, so list every site that the job reads. Keep in mind that a listed host is also open to the sandbox, not just to the web tools.